**Q: We build our MCP server list from a form, and sometimes the `type` field comes through as an empty string or null. After upgrading the TypeScript Agent SDK, `setMcpServers()` rejects those entries. Is that intended?**

Yes, the refusal is deliberate. Version 0.3.352 of the Claude Agent SDK for TypeScript changed `setMcpServers()` to refuse an MCP (Model Context Protocol) server whose `type` is empty or null, and to report this with a clear error.

The fix belongs in the code that builds your list. Validate the form input so that no server entry reaches `setMcpServers()` with an empty or null `type`.